**A Claude plugin for running MCP servers in a cloud**

Deploying a Model Context Protocol (MCP) server, monitoring it and managing it are the three jobs that one Claude marketplace plugin covers, and it does the same three jobs for MCP Apps. The servers and apps that it handles are in a cloud described as "the cloud built for MCP", which is the wording of the plugin's own marketplace listing. Both that cloud and the plugin are called Manufact.